# Questions and Answers: Reading a Claude API `UserProfile` Response

**What does a `UserProfile` describe?**
It records an entity that a platform serves through the Claude API. A company to which the platform resells Claude access is one example, and an end-user of the platform's product is another. The answers below describe a sample 200 response from the Get User Profile endpoint.

**How can I tell what kind of object came back?**
The sample's `type` field is `"user_profile"`. It sits at the top level beside `id`, `name`, `metadata`, `access_type` (shown as `"application"`), `created_at` and `updated_at`.

**Where are the enforcement fields?**
Both are top-level. The sample shows `enforcement_status` as `"unrestricted"` and `enforcement_actions` as `[]`. The two remaining top-level fields, `external_user_details` and `programs`, are nested objects.

**Where do I find the country or the reference ID?**
Look inside `external_user_details`. The sample has `country` set to `"US"` and `reference_id` set to `"user_12345"`, along with `account_status` (`"active"`), `entity_type` (`"business"`) and an `onboarded_at` timestamp. Its `email_hash` and `name_hash` are null.

**What is inside `programs`?**
Two keys appear, `cyber` and `efs`:

```json
"programs": {
  "cyber": {
    "requirements": null,
    "status": "active",
    "tiers": {
      "a": { "status": "inactive" },
      "b": { "status": "inactive" },
      "c": { "status": "inactive" }
    }
  },
  "efs": null
}
```

The `cyber` object holds `requirements`, `status` and `tiers`, while `efs` is null in the sample.

**Does the `cyber` status match the tier statuses?**
In the sample it does not. Each of the tiers `a`, `b` and `c` has a `status` of its own, and all three read `"inactive"` while `programs.cyber.status` reads `"active"`.